**How to Run and Manage the learning-output-style Plugin**

The learning-output-style plugin from Anthropic makes sessions with Claude interactive by instructing Claude to have the user write key parts of the code.

1. **Check the warning first.** The plugin adds instructions that cost tokens, and its learning mode is interactive. Its README says not to install it unless both of these are acceptable.

2. **Install it and start a session.** There is nothing further to configure. The plugin activates by itself at the start of every session, using a SessionStart hook that injects additional context telling Claude to take an interactive teaching approach.

3. **Understand the mechanism.** According to the README, this SessionStart hook pattern "is roughly equivalent to CLAUDE.md, but it is more flexible and allows for distribution through plugins." The behavior that it delivers merges two output styles, the unshipped "Learning" style and the deprecated "Explanatory" style.

4. **Disable it to keep the code.** A disabled plugin's code stays installed on the device.

5. **Uninstall it to remove the code.** Uninstalling takes the plugin's code off the device.

6. **Update it by making a copy.** In the README's terms, updating the plugin means creating a local copy of it and personalizing that copy. The README's hint is to ask Claude to read https://docs.claude.com/en/docs/claude-code/plugins.md and do the setup.